**A Page-Order Tour of the Initiating-Coverage Report**

The initiating-coverage skill in Anthropic's anthropics/financial-services repository ships a template for an equity research initiation report. Five stops in page order show what a reader of the finished report meets.

**Page 1.** The template's chart list assigns three charts here. One line chart traces revenue or annual recurring revenue (ARR) through history and projections, a multi-panel dashboard gathers key metrics, and the third chart covers market positioning or margin progression.

**Pages 3-5.** Investment Thesis & Risks also has three charts: total addressable market (TAM) growth and opportunity in stacked area form, a 2×2 bubble matrix of competitive positioning, and a waterfall or line chart of the margin expansion pathway.

**Pages 6-17.** Company 101 calls for 6-8 charts. The list names a business model flow chart, a horizontal company timeline, funding history bars with a valuation line, an organization chart, a product portfolio matrix, customer segmentation as a pie or tree map, a geographic revenue breakdown and customer cohort retention.

**Pages 32-34.** The valuation analysis includes the football field, a horizontal bar chart with one distinctly colored bar per method. The methods are discounted cash flow (DCF) analysis, trading comps on next-twelve-months (NTM) figures and precedent transactions. A vertical line shows the current stock price, and the overall valuation range is stated.

**Pages 35 and beyond.** Appendices and disclosures close the report. Appendix A points to the Excel financial model, B gives extended management bios if the main text lacks them, C adds product detail if needed, and D lists industry data sources.